A programmer at a fitness coaching company notices that some clients' video shows up sideways in her Windows desktop viewer. She also wants to know each picture's size and origin, and whether a frame object supports reference counting.

The Zoom Video SDK for Windows answers these through `YUVRawDataI420`, its raw video frame interface. `GetRotation()` returns 0, 90, 180 or 270, the value she checks for the sideways picture. `GetStreamWidth()` and `GetStreamHeight()` give dimensions, and `GetSourceID()`, `GetTimeStamp()` and `IsLimitedI420()` complete the metadata.

Reference counting has three methods:

```cpp
virtual bool CanAddRef() = 0;
virtual bool AddRef() = 0;
virtual int Release() = 0;
```

`CanAddRef()` and `AddRef()` return `bool`, while `Release()` returns `int`. The Windows API reference in the partner-built Zoom plugin lists all of these on the same class.